**A repeat approval with unchanged scopes**

When a customer whose connection has a refresh token goes through approval a second time with identical scopes, exchanging the new code fails in Claude Platform OAuth (beta). The token endpoint replies with `invalid_grant`. That error isn't specific to repeat approvals: an expired or spent code, an approver who has since signed out, and a `redirect_uri` or `code_verifier` mismatch all lead to it, and a mismatch consumes the code. Token refreshes can also end in `invalid_grant`.